Claude Code hooks, the user-defined shell commands that run at set points in Claude Code's lifecycle, serve three broad purposes: enforcing project rules, automating repetitive tasks, and integrating Claude Code with tools you already use. In practice, a hook can format a file after an edit, validate a command or block it before it executes, send a notification when Claude needs input, or inject context at the start of a session.